An `httpx` import is a reason to look at a module during an `anthropic` Python SDK 0.x to 1.x upgrade, and it does not always lead to an edit. The strings `import httpx` and `from httpx` mark modules that may hand `httpx` objects to the SDK, whose HTTP layer in 1.x is the fork `httpx2`. Where a module uses `httpx` to call some other service, those calls remain unchanged.

```bash
rg -n -F "import httpx" src/
rg -n -F "from httpx" src/
```